If you no longer want an artifact displayed on your Claude profile, a beta feature on Ultra plans, note that taking it off the page and shutting off its link are separate steps. People who have the link can still use it after the artifact leaves the profile, until you set the artifact to private. To get it off the page, go to your profile, open that artifact's three-dot menu, and select "Remove from profile."